**Same or higher Max tier gift for a Claude Max subscriber**

A Claude gift subscription for the same or a higher Max tier extends or upgrades a web Max subscriber's plan accordingly. It differs from a lower-tier gift, whose value is converted to account credit for future invoices. The rule is for people who subscribe to Max on the web; active iOS App Store or Google Play Store subscriptions need to end before any gift is redeemed.